**Q: I already have the released version of my Claude Code plugin installed. If I load my working copy with `--plugin-dir` under the same name, which one runs? Should I uninstall first?**

There's no need to uninstall. A plugin loaded by `--plugin-dir` or `--plugin-url` is session-only, and when it shares a name with an installed plugin, Claude Code loads the session-only copy for that session and skips the installed one.

The installed copy loads instead in two cases. One is that managed settings lock that plugin name. The other is that you disabled the session-only copy, which is identified as `<name>@inline`:

```bash
claude plugin disable <name>@inline
```

If your working copy seems to be ignored, check for those two conditions.